**Which connectors work with file transfers**

File transfers in Claude Code, a beta feature for sending a file from your computer to a connector, require a connector that was added in claude.ai from the Anthropic Directory (https://claude.ai/directory), the catalog of reviewed connectors, and that supports file transfers. Google Drive, Gmail and Microsoft 365 are handled separately: they use their own file tools instead.